A staffing firm's finance lead reads out a positive credit balance over the phone, yet the job-description writer that the firm subscribes to keeps reporting 402 `linked_organization_spend_limit_reached`. The developer suspects a bug.

Both observations can be true. The product uses linked billing, a Claude Platform OAuth beta feature that charges Claude API requests to the customer's organization, and some credits can't pay for those requests. A balance above $0 USD can therefore still produce this error.

Timing matters as well. If the firm buys credits on its Billing page, the purchase can take some time to apply, and a request sent soon afterward can still be refused, so the developer should try again later. The same code also covers the firm's spend cap for the app and its monthly spend limit, which a person with the Admin or Billing role can check in the Claude Console.